The Trend panel of the morning-plant-pulse dashboard, in Anthropic's Claude for Manufacturing plugin, is drawn from stored `pulse_days` records and never from a prior page. Each series covers the last 14 and the last 30 production days. OEE (overall equipment effectiveness) is plotted with availability, performance and quality as separate lines. Output against plan gets one series per unit of measure and is never summed across units. Downtime minutes come from ranked records only.